An administrator whose company already uses Claude Enterprise opens the Claude Console from the Google Cloud console and finds an organization other than the familiar one. That is expected. Setup made a separate Anthropic organization for the Google Cloud project, and the sign-in from Google Cloud goes to it. Existing Anthropic organizations, Claude Enterprise ones included, are not reused by Claude Models on Google Cloud (Anthropic managed), the Claude API run by Anthropic and reached through a Google Cloud project.